**`occurrence_id`** is the query parameter that narrows a Zoom meeting deletion to one occurrence, meaning one instance of a recurring meeting. The meeting-automation guide in the partner-built Zoom plugin for Claude (anthropics/knowledge-work-plugins) appends it to the ordinary delete endpoint, producing an HTTP DELETE to `https://api.zoom.us/v2/meetings/{meetingId}?occurrence_id={occurrenceId}`. Deleting a whole meeting uses that same path, so the parameter is what targets a single occurrence.

```javascript
async function deleteOccurrence(meetingId, occurrenceId) {
  await axios.delete(
    `https://api.zoom.us/v2/meetings/${meetingId}?occurrence_id=${occurrenceId}`,
    { headers: { 'Authorization': `Bearer ${accessToken}` }}
  );
}
```